**Our organization is tax-exempt, but I didn't see any place to say so when signing up for Claude Team. Did I miss a checkbox?**

You didn't miss anything. Creating a tax-exempt Team plan account during sign-up isn't currently possible, so exemption is handled after you subscribe. Click the message icon in the bottom right of the Claude Help Center to contact Anthropic's Support team, and share your tax-free verification document. The Billing team reviews it. After that review, Anthropic can manually mark your billing account as exempt and issue a credit note that refunds any tax charges.